A Claude for Government Web import copies a user's own conversations and projects from the retired web app into Claude Desktop, but it is not a complete record of that user's web app data. Some data is left out, for example files that the user added to a colleague's project. For a legal hold or records request covering the web app, the agency contacts its Anthropic representative.